`tool_removal` blocks withdraw a tool from a running Claude API conversation, and `tool_addition` blocks bring one in. Together they are the append-only way to change the tool set mid-conversation. Editing the `tools` parameter alters the prefix that prompt caching matches on and restarts the cache; these blocks keep the cached prefix. They are not available on every model, so a harness should confirm availability for its model before relying on them.